Attention, according to its own listing in the Claude marketplace, does three things with a user's sales communications. It captures every call and email. It extracts key insights from what it has captured. It then syncs that intelligence to the user's other apps, and the listing says this syncing happens automatically. These are the listing's claims about Attention, which is offered as a connector for working with sales conversations from Claude.